**Setting `timeout` below expected latency (Anthropic Python SDK)**

A `timeout` shorter than a non-streaming request's expected latency does not produce an earlier answer in the Anthropic Python SDK. The client ends the connection and retries, and no response has been received at that point. The non-streaming timeout is 10 minutes by default, and a lower value such as `Anthropic(timeout=20.0)` applies the same rule to Claude API requests expected to need more than 20 seconds.